Whether a business is cyclical or defensive, how sensitive it is to interest rates, how exposed it is to foreign exchange, and which geopolitical factors touch it are all treated as macroeconomic risks in Claude's company research. Debt levels and covenants, funding requirements and the timeline to profitability count as financial risks, joined by cash burn rate when the company is unprofitable. Both groupings appear in Step 6, Risk Assessment, of Task 1 in the initiating-coverage skill within Anthropic's financial-services GitHub repository.